`b.Content.ErrorCode` reports a failure in a code execution result block in the Anthropic Go SDK. When to read it depends on `b.Content.Type`. For a `BashCodeExecutionToolResultBlock`, read it whenever the type is not `"bash_code_execution_result"`. For a `CodeExecutionToolResultBlock`, read it when the type is neither `"code_execution_result"` nor `"encrypted_code_execution_result"`.

```go
case anthropic.BashCodeExecutionToolResultBlock:
    if b.Content.Type != "bash_code_execution_result" {
        fmt.Println("error:", b.Content.ErrorCode)
    }
case anthropic.CodeExecutionToolResultBlock:
    if b.Content.Type != "code_execution_result" &&
        b.Content.Type != "encrypted_code_execution_result" {
        fmt.Println("error:", b.Content.ErrorCode)
    }
```